After any failed attempt to link its Amazon S3 bucket to a Claude workspace, an orchestra's tour-logistics assistant runs a cleanup step, because its developer fears a half-finished link.

For approval errors, that step has no work to do. In Enterprise Frontier Safeguards (EFS, in beta), Anthropic approves customer-owned storage either for an entire organization or for chosen workspaces only. The Admin API attach request, which sets a workspace to use a bucket, reports trouble with that approval in `error.details.error_code`:

- `grant_required`, with status 400: the approval doesn't cover this workspace.
- `authorization_check_unavailable`, with status 503: the approval couldn't be checked at that moment.

Nothing changes in either case. The developer can skip the cleanup for these two codes, then get the workspace approved for the first or wait and resend for the second.